**Decision guide: reply, keep reading, or stop in a Managed Agents stream (Ruby SDK)**

Events that a Claude Managed Agents session streams through `client.beta.sessions.events.stream_events(session.id)` call for different reactions. Replies are sent with `client.beta.sessions.events.send_`.

| Event | Condition | Reaction |
|---|---|---|
| `:"agent.tool_use"`, `:"agent.mcp_tool_use"` | `evaluated_permission == :ask` | Send `user.tool_confirmation` |
| `:"agent.custom_tool_use"` | `ask` | Confirm before running the tool |
| `:"agent.custom_tool_use"` | `deny` | Do not run it and do not answer it |
| `:"session.error"` | Any | Log it and keep streaming |
| `:"session.status_terminated"` | Any | Break |

**Why is a call paused?** An `:ask` appears when the permission policy is `always_ask`, or when it is `auto` and no determination was made. The tool involved is named in `event.name`.

**Which reply fits?** A permission decision and a tool's output use separate event types with separate id fields. A decision is `user.tool_confirmation`, with `tool_use_id`. The output of a custom tool that your application has run is `user.custom_tool_result`, and its `custom_tool_use_id` is the id of the `agent.custom_tool_use` event:

```ruby
client.beta.sessions.events.send_(
  session.id,
  events: [{
    type: "user.custom_tool_result",
    custom_tool_use_id: "sevt_abc123",
    content: [{type: "text", text: "All 42 tests passed."}]
  }]
)
```

**Does an error end the run?** The loop should continue, since work can stay open after `:"session.error"`. Record `event.error&.message || "unknown"` and read the next event.

**What if the connection itself is lost?** Reconnect in three moves. Open a new stream so that it buffers. Gather past ids into a `Set` with `client.beta.sessions.events.list(session.id).auto_paging_each { |past| seen_event_ids << past.id }`. Then read live events, passing over ids that the set holds and adding the rest.